A platform engineer knows that some customer questions pass through three specialist agents in a row, and she fears the tests only try them one at a time. She needs to know whether each real sequence has a test. The as-tool plan for the support-desk example in Anthropic's single-agent-loop-kit (audit date 2026-10-09) checked this with:

```
chain_coverage.py --exclude router
```

A chain is a sequence of subagents seen in production, and all nine chains had a task. Two included diagnostics: `diagnostics` alone (t09, t12, t16) and `diagnostics -> orders -> shipping` (t12). Task t12 graded both ends of its chain. It checked the error code from diagnostics and the October 6 ETA, which only shipping has and which needs the tracking id from orders to survive the handoff.